**Triage does not inherit severity scores**

The triage step of the Claude Cookbook vulnerability detection agent, a Python Claude Agent SDK pipeline, deliberately does not inherit the find agent's severity scores. The find agent is the earlier step that hunts for memory-safety bugs, and triage is the fresh `query()` call that filters its output. Triage works out severity again, from reachability across the trust boundaries in the threat model, because re-deriving it independently is a cheap way to catch overconfidence.